**Q: Turned on prompt caching for Claude Haiku 4.5 and some input got *more* expensive. Did I break something?**

Probably not: on Claude Haiku 4.5, putting tokens into the prompt cache is billed above the base input price of $1 / MTok (per million tokens). A 5-minute cache write costs $1.25 / MTok, and a 1-hour cache write costs $2 / MTok.

The saving comes on reads, which cost $0.10 / MTok. Take one million tokens of prompt as an example. A 5-minute write plus one read totals $1.35, compared with $2 for sending those tokens twice as ordinary input. A write that is never read just costs extra. These figures are specific to Claude Haiku 4.5, since cache read pricing differs by model.